The only credential that a contractor received for a veterinary appointment assistant on Claude Sonnet 5.5 is a bearer token. She needs to check whether the app's history edits discard Claude's earlier reasoning, and she assumes that the test tool demands an API key.

It doesn't. `drop_block_probe.py`, the probe for preserved thinking (the check that ties each `thinking` block to the unchanged conversation before it), calls `/v1/messages` with either credential:

- `ANTHROPIC_AUTH_TOKEN` is sent as a bearer token.
- `ANTHROPIC_API_KEY` is sent in the `x-api-key` header.

She exports `ANTHROPIC_AUTH_TOKEN` and runs the probe. If she is later given a key, she should unset the token first, because with both variables present the probe sends only the token and ignores the key. The probe is first-party only, so it cannot replay captures taken on Amazon Bedrock or Google Cloud Vertex AI. The self-test should run with a test credential, never against production traffic.